A finance director asks Tomás, the IT administrator, who had the AI add-in rewrite the quarterly forecast workbook. The company runs Office agents through Google Vertex AI, and the trace data shows no names.

Tomás can still answer from the spans (timed trace records) that Office agents send to the company's custom OpenTelemetry collector. In direct provider deployments (Amazon Bedrock, Google Vertex AI, or a gateway), spans have no `user.email` or `user.account_uuid`, so attributing activity to a person takes three steps:

1. Filter spans by `session.id` to isolate one continuous add-in session.
2. Read `document.url` to identify the file, here the forecast workbook.
3. Correlate that session with identity provider logs: Entra sign-in events, gateway access logs, or the bootstrap endpoint's request log.

The first two steps use the collector's data. The user's identity comes from the third.